**Q: I assumed the Claude Messages API would renew my MCP server's OAuth token and remember the server between calls. Which parts are on me?**

Both are. With the MCP connector (in beta), each request carries `mcp_servers`, which describes the remote Model Context Protocol server, and a matching `mcp_toolset` in `tools`. For a server that uses OAuth, you obtain the access token, you refresh it, and you pass it as `authorization_token`.

```json
{
  "mcp_servers": [
    {
      "type": "url",
      "url": "https://mcp.example.com/sse",
      "name": "example-mcp",
      "authorization_token": "YOUR_TOKEN"
    }
  ],
  "tools": [
    {"type": "mcp_toolset", "mcp_server_name": "example-mcp"}
  ]
}
```

After your application refreshes the token, put the new value in `authorization_token` on the requests that follow.